**Some artifacts I made in Claude chats in early 2026 are missing from the artifact list in my data export. Are they lost?**

They're probably legacy artifacts, the term for artifacts made in a chat before September 16, 2026. The artifact list in a Claude data export, which gives a link for each artifact, skips legacy artifacts, and it also skips any artifact that was deleted. For a legacy artifact, look in the chat where you created it, since its text is usually there. The link-based artifact list is a change that is still rolling out, and exports that haven't received it may still include artifacts' contents.